**Q: Regex on the error string to spot a missing model in the Claude API. Fine or not?**

Not fine. Matching on message text is the wrong way to detect Claude API failures. The Anthropic SDKs map each HTTP status code to a specific typed exception class, and your code should always catch those classes. An unknown model, or one that isn't available to your organization, comes back as a 404, which the Python SDK raises as `anthropic.NotFoundError`:

```python
try:
    msg = client.messages.create(...)
except anthropic.NotFoundError as e:
    ...
```

The same 404 is `NotFoundException` in Java and PHP and `AnthropicNotFoundException` in C#. Go works differently: its SDK returns one `*anthropic.Error` for all non-2xx responses, so you unwrap it with `errors.As` and branch on `StatusCode`, again without reading the message.